# Writing a JavaScript consumer for hillclimb `state.json`

A script that posts eval results elsewhere can read the `state.json` written by hillclimb eval reporting (in the Claude API skill's eval tooling) instead of scraping `report.html`. This Node.js example prints a short digest:

```js
import { readFileSync } from "node:fs";

const state = JSON.parse(readFileSync("state.json", "utf8"));
if (state.schema !== "hillclimb/v2") console.warn("unexpected schema", state.schema);

console.log("baseline:", state.variants[0].id);
console.log("metrics:", state.metrics.map((m) => m.id).join(", "));
console.log("examples:", state.examples.length);
console.log("best:", state.summary?.best_variant ?? "not recorded");
console.log("headline metric:", state.summary?.headline_metric ?? "not recorded");
```

The unguarded accesses rely on the three required arrays: `metrics` (what each example is graded on), `variants` and `examples` (every row in the eval set). Taking `variants[0]` as the baseline is sound because the baseline is listed first and arrays keep their order. All keys are `snake_case`, and the version string is `"hillclimb/v2"`.

Optional chaining guards the rest. `source`, `perf_fields`, `metrics_md` and `summary` may each be absent. Inside `summary`, all six fields are optional as well: `narrative` (markdown), `best_variant` (a variant id), `headline_metric` (a metric id), and the `SplitScore` values `test`, `val` and `train`.

One thing this script cannot do is report adapter problems. The top-level `warnings`, `errors` and `trace_stats` values are stripped by `build-report.mjs` before the file is written, because they may expose absolute paths and filesystem error text. They exist in the in-memory result of the adapter's `load()` and reach stderr only under `--check`.